A hardware startup's founder plans to lease digital photo frames to families for two years, and asks whether customers must be told how to load altered software. The frames run code under the GNU General Public License v3.0, which THIRD_PARTY_NOTICES.md in the anthropics/skills repository reproduces for FFmpeg 7.0.2.

Section 6 applies when object code is conveyed in, with, or specifically for use in a User Product, such as a household consumer product, as part of a transaction transferring the right of possession and use in perpetuity or for a fixed term, however the transaction is characterized. Then the Corresponding Source must be accompanied by Installation Information: the methods, procedures, keys or other information required to install and execute modified versions. The requirement does not apply if neither the founder nor any third party retains the ability to install modified object code, for example when the work is installed in ROM.